Which type should Rust code look for when the Claude API reports an error midway through a streamed response, and how can the code examine it? The Claude API Rust SDK surfaces such a mid-stream API error as the `Event` variant of `StreamError`, written in full as `anthropic::StreamError::Event`, and that variant exposes `kind()`. Handling it matters because a stream that is already running gets no retry from the SDK.